**Q: I assumed the exclusions in the Binder Gauntlet template were only about dangerous targets like toxins and pathogens. Is that all they cover?**

They go further. Besides the commitments on toxins, pathogen proteins and enhanced containment, the exclusions paragraph of the template use case statement in Anthropic's Binder Gauntlet guide restricts the data submitted and the scope of work. The organisation commits not to submit patient-derived sequences, protected health information or customer-level clinical data. It also commits not to use the grant, its approved access under the program, for work outside the declared categories. In this template those categories are "Drug and countermeasure discovery and preclinical support" and "Bioinformatics, computational biology, and research data infrastructure".